**Q: How should I pull the JSON out of a Claude Sonnet 5.5 reply that mixes prose and JSON? I asked for JSON in the prompt, without structured outputs.**

Scan for the last complete JSON value:

1. Fail the Claude API response if `stop_reason` is `"max_tokens"`.
2. Look only at the `text` blocks.
3. At each `{` or `[`, attempt to parse a JSON value.
4. After a successful parse, resume where that value ends, so that values nested inside it aren't counted separately.
5. Keep the last value you found.
6. Confirm that it has the fields you expect, and retry once if it doesn't.

In testing with Claude Sonnet 5.5, this procedure made nearly every response usable and left accuracy unchanged.